A developer for a debate league shows each contestant's name as they arrive, and that works. Her code to highlight whoever has the floor reads the name the same way and comes back empty.

The data has a different shape. According to the Pattern 3 example in the guide "Retrieve Meeting Details and Subscribe to Events", part of the partner-built Zoom plugin in anthropics/knowledge-work-plugins, the Zoom Meeting SDK `onUserJoin` event data carries `userId` and `userName` directly. The `onActiveSpeaker` data is instead an array of `{ userId, userName }` objects:

```javascript
ZoomMtg.inMeetingServiceListener('onUserJoin', (data) => {
  // data.userId, data.userName
});

ZoomMtg.inMeetingServiceListener('onActiveSpeaker', (data) => {
  // data: [{ userId, userName }]
});
```

Her speaker highlight has to read the names from the objects inside that array rather than from `data` itself.